Priya, a backend developer at a logistics firm, had written a Python function that looks up shipment status. She wanted Claude to call it during conversations, but she could not see how Claude would know the function existed, what to pass to it, or when it was relevant.

The missing piece is a tool schema. In tool use with Claude, the step that follows writing the tool function is creating a JSON schema. That schema tells Claude which arguments the function expects and how to use it. Claude reads it as documentation, and from it works out when to call the tool and how to call it.

For Priya, this means describing her lookup function in a specification with a `name`, a `description` and an `input_schema`. A well-written function paired with a detailed schema gives Claude what it needs to use the tool properly in conversations.